**Comparison: Four Claude Legal Plugins That Check Against an Organization's Own Standards**

Four plugins in Anthropic's *Claude for the legal industry* guide measure incoming work against a standard that the user's organization supplies. They differ in the standard and in what they examine.

| Plugin | The user's standard | What is checked against it |
|---|---|---|
| Privacy Legal | Playbook | DPAs (data processing agreements) |
| Product Legal | Framework | Launches |
| Regulatory Legal | Materiality threshold and policy library | Regulatory feeds and new rules |
| AI Governance Legal | Governance tiers | AI use cases |

Privacy Legal also triages privacy impact assessments (PIAs) and data protection impact assessments (DPIAs), and drafts responses to data subject access requests (DSARs) with the right statutory timeline. Product Legal, which Anthropic calls "the connective tissue between a Product Review Doc and a launch," checks marketing claims for substantiation, triages "can we do this?" questions, and learns what actually blocks a launch at the user's company.

Three of the four watch for policy falling out of step. Privacy Legal looks for drift between what a policy promises and what practice does. AI Governance Legal checks whether the AI policy has kept pace with practice; it also runs impact assessments, reviews vendor AI terms, and ships with a policy-starter skill that drafts a firm AI policy from published model policies. Regulatory Legal compares policy with outside change: it filters the feeds it watches by the materiality threshold, diffs new rules against the policy library, tracks gaps and comment deadlines, and drafts proposed policy updates for review.